Which edits are safe during a busy onboarding week? The team behind a payroll-question chatbot needs to update client authentication, adjust permissions, and add a callback URL. Their app is live on Linked billing, the Claude Platform OAuth beta feature that bills requests to customers' linked organizations.

The first two tasks can go ahead, since changes to permissions or client authentication start no review. The callback is different. Changing a live app's redirect URIs, homepage, logo, or name sends it to Anthropic for review, and until approval new connections are limited to test users, the people on the app's **Test users** list. A rejection leaves that limit in place. The team therefore postpones the callback until onboarding is over.

An organization that Anthropic invoices for API usage has no such wait. With invoiced billing, publishing isn't reviewed and no change starts a review.